**Q: Our overnight batch job writes very long reports using `output-300k-2026-03-24`. A colleague says the header works on any Opus model. True?**

It isn't. On Claude Opus 5.5, the `output-300k-2026-03-24` beta header raises the output limit for batch requests. On Claude Opus 5.6 the header has no effect, so extended batch output isn't available.

If your job moves to Claude Opus 5.6 and keeps a `max_tokens` value over the standard limit, the request returns an error, header or not. Lower the value so that batch output stays within the standard limit. The parameter's name depends on your SDK: `maxTokens` in Java and PHP, `MaxTokens` in C# and Go, and `max_tokens` otherwise.